The SDK's computer toolset class is the recommended first step for building computer use in Python or TypeScript. Computer use is the client-side Claude API tool through which Claude requests desktop actions that your application executes. The class covers two pieces of that exchange: it parses each action that Claude requests, and it builds the result for that action. It is a beta feature of the SDK.